An open-ended assignment is no reason to give a Claude Managed Agents agent the web tools, and neither is a general-purpose one; both keep them off. The test is whether the job, as it was described, needs the web. If a job needs search, the developer sets `enabled` to true on the `web_search` entry under `configs` in `agent_toolset_20260401` (beta `managed-agents-2026-04-01`), and `web_fetch` has the same switch:

```json
{
  "type": "agent_toolset_20260401",
  "default_config": { "permission_policy": { "type": "auto" } },
  "configs": [
    { "name": "web_fetch", "enabled": false },
    { "name": "web_search", "enabled": true }
  ]
}
```